`headersHelper not run` can persist in Claude Code even after you accept the trust dialog, if the session started in your home directory. The message means an MCP server's `headersHelper` shell command was skipped because the folder lacks saved trust, and trust accepted in the home directory is held for the current session only. Work from a project directory you have trusted instead.